Bulk changes to records in a Zite workspace are covered for creating and updating, but the tool list of the Zite plugin for Claude shows no bulk tool for deleting. The two bulk tools sit alongside three that create, update and delete a record. Together the plugin's record-writing tools are:

```
create_record
update_record
delete_record
bulk_create_records
bulk_update_records
```